Quantium is an AI and data analytics company headquartered in Australia. It has more than 23 years of experience building AI and data solutions for organizations in five areas: retail, consumer, financial services, government and health. The firm designs, builds and deploys AI agents for a portfolio of large-scale enterprise clients. Anthropic featured Quantium in a Claude Enterprise customer Q&A titled "Quantium scales Claude across Australia's largest enterprises."